**Briefing: when the QuickDesign CLI skill has Claude ask, and when it does not**

The QuickDesign CLI skill (`quickdesign`, in the anthropics/claude-plugins-community repository) uses `AskUserQuestion`, a tool that presents a structured list of options, at set points in producing a UGC (user-generated content style) video.

**Format question skipped, spoken video.** A supplied script, or wording such as "talking-avatar", "creator says", "voiceover", "explainer" or "ad with script", settles the matter. Claude builds the script, includes it in the plan summary, and generates with `generate_audio: true` and inline quoted speech.

**Format question skipped, silent video.** A static-image animation reel, or wording such as "OOTD reveal", "motion only", "no audio", "B-roll" or "Pinterest aesthetic", settles it the other way.

**Asked when no avatar image was supplied.** Before generating, Claude offers an uploaded creator headshot, a pick from the QuickDesign avatar library of 5,000+ portraits, or a creator described in prose, which carries a synthetic-look risk. For a user who gave only a brief, the library is the recommended choice.

**Asked when camera intent is uncertain.** Multi-angle video requires an explicit request, for instance "alternate angles each segment" or "studio-style multi-cam UGC". In doubtful cases the options are Fixed camera (recommended for documentary UGC) and Multi-angle (cinematic cuts).

**Asked after segment 1 of a multi-segment plan.** Once the plan summary is approved, Claude renders the first segment alone, shares its video URL in the chat, and offers "Looks good — render Segs 2..N", "Re-render Seg 1" and "Cancel the multi-segment plan". The remaining segments are rendered in parallel, with the extracted audio, only after "Looks good".